Mei runs the mobile team and is the assigned channel manager for its Slack channel. The team just moved to a new code repository, and she was drafting a ticket asking IT to point Claude at it and switch the model. She doesn't need the ticket. In Claude Tag, the product that runs Claude in Slack, channel managers can set the default model, repositories, connections, and plugins for the channels assigned to them. Mei finds any Claude reply in the channel, clicks **Configure** in its footer, and makes the changes on the claude.ai page that opens for that channel.

These extra controls come with being a channel manager and reach only assigned channels. Other channel members use the same link for the channel's instructions and for whether Claude replies without an @-mention, unless an admin restricts editing.